**Hi all! When Claude sign-in comes back with `access_denied`, our page only has a "Try again" button. Good enough?**

Add another way to log in. In signing in with Claude, which is in beta, `access_denied` on the redirect covers two situations: the person declined, or the person can't approve the request. Some people can't approve any sign-in request, and a lone retry button leaves them stuck.

Word the message with both groups in mind. Explain that the sign-in didn't complete, and avoid assuming that the person refused. Something like "Signing in with Claude didn't complete. You can log in another way below" works, followed by your app's other login options.